Having narrowed the models allowed on his organization's seat tiers, an administrator named Kwame assumed that the assistant in the Claude for Government admin portal would be confined to the same short list. He went looking for confirmation of which model answered him and where his questions traveled.

For Ask Claude, the portal's question panel, seat tiers don't decide this. Anthropic chooses the model, and the models that an organization's seat tiers allow don't limit that choice. Editing the tiers therefore won't steer which model replies in the panel.

As for the destination, each Ask Claude question goes to a model endpoint inside the Claude for Government FedRAMP High boundary. What travels with it is the conversation so far and whatever Claude reads from the deployment for that question.